Birdwatchers upload sightings to a survey agent that cross-checks range maps and migration records through tools. The developer has turned on summaries in Claude Opus 5.6 and wants to quote them in the club newsletter as "the model's exact words."

That label would be wrong. When the `display` field of `thinking` is `"summarized"` or `"updates"` (beta, header `thinking-display-updates-2026-08-18`), the text in `thinking` blocks is a summary, not the model's original wording. Use it only for display, such as a live feed while the agent works.

To build that feed, walk the response in order. Render each `text` block and each `thinking` block that has content, and skip the empty ones on screen. Claude Opus 5.6 can also be prompted for progress updates, its longer notes between tool calls.